The operations manager of a publishing house lists chores for AI: compile routine sales reports, process standard documents, and move articles from first draft to publication. He cannot tell which need one helper and which need a chain of steps.

The pattern selection guide in Anthropic's "Building Effective AI Agents" draws that line. It says single agents work best for customer service processes for well-defined product categories, document processing with clear business rules, code review and basic development tasks, and routine analysis and reporting.

Sequential workflows, where stages run in a defined order, work best for multi-step approval processes, content creation pipelines (draft → review → publish), data transformation and validation, and compliance checking with multiple criteria.

His reports suit a single agent, as do the documents if their business rules are clear. The article pipeline suits a sequential workflow.